The `ANTHROPIC_LOG` environment variable switches on logging for the Anthropic Python SDK, which writes through Python's standard library `logging` module. Set to `info`, it produces a line per request. Set to `debug`, it adds request bodies, which means prompts are written to the logs. Output at the `debug` level can also include credentials, so those logs must be kept private.

```bash
export ANTHROPIC_LOG=info
```